Someone writing the system prompt for a hotel housekeeping app's agent needs to say where the code will be. The session names only the repository address and a token, with no folder or branch.

Claude Managed Agents (beta, header `managed-agents-2026-04-01`) fills in both values on a `github_repository` resource. Without `mount_path`, the clone goes to `/workspace/<repo-name>`. Without `checkout`, the repository's default branch is checked out. This Python entry in the session's `resources` list puts the default branch in `/workspace/housekeeping`:

```python
{
    "type": "github_repository",
    "url": "https://github.com/org/housekeeping",
    "authorization_token": "ghp_your_github_token",
}
```

If the same prompt will be reused for several repositories, a fixed location is easier to describe. Adding `"mount_path": "/workspace/repo"` sets one. A custom `mount_path` names a directory under `/workspace`, and the field is `mountPath` in Java and PHP and `MountPath` in C# and Go.